**Full sentences in, inventory out**

"A sofa that survives two cats and fits a narrow stairwell," types a shopper on a furniture site. On a sister site, a traveler writes, "Morning flight to Lisbon, back before the weekend." The engineer who maintains both Claude-powered search boxes suspects that accepting free wording settles the classification.

It does not. Claude Platform calls an offering promptable or non-promptable based on what end customers can do, and what they get back counts. A retail shopping assistant lets people describe what they want in their own words and returns matching listings from the developer's catalog. Travel search lets people describe a trip in their own words and returns hotels or flights from the developer's inventory. Both are typical non-promptable offerings, with "limited output" as the reason. For the furniture site, displaying Claude's unrestricted replies alongside the listings would make it promptable.